**Installing `e2e-stop-hook-capture.sh` on a self-hosted runner**

The end-to-end capture hook records Claude's final replies during tests of a Claude Code self-hosted environment (public beta, Team and Enterprise plans). It is installed under `~/.claude/` on the test runner's host, in two parts:

- The settings block that registers the Stop hook is merged into `~/.claude/settings.json`.
- The script is saved as `~/.claude/hooks/e2e-stop-hook-capture.sh` and made executable.

This location works because the runner seeds its host's `~/.claude/` into every session.